**Forcing a tool on one turn has a caching price**

A conversation with Claude Opus 5 uses prompt caching and lets Claude decide about tools, then requires `get_weather` on a single turn:

```python
tool_choice={"type": "auto"}                         # earlier request
tool_choice={"type": "tool", "name": "get_weather"}  # next request
```

After the switch, the system prompt and the tool definitions are still cached, but the cached messages are no longer valid. The cause is the altered `tool_choice` value, since changing that Messages API parameter between requests invalidates the messages in the cache.